Errors and chat messages arrive on separate delegate callbacks in the Windows session join example for the Zoom Video SDK, part of the Zoom plugin in Anthropic's `knowledge-work-plugins` repository. An error comes with a main code and an integer detail code:

```cpp
void onError(ZoomVideoSDKErrors errorCode, int detailErrorCode) override
```

For chat, the program needs to know who wrote a message and what it says. Given the message pointer `msg`, it obtains the author from `msg->getSendUser()->getUserName()` and the text from `msg->getContent()`, both inside `onChatNewMessageNotify`.